**Q: Command and flags for the privacy-legal setup interview?**

In the privacy-legal plugin from Anthropic's claude-for-legal repository, you start the setup interview with this command:

```
/privacy-legal:cold-start-interview
```

The skill's argument hint lists two arguments. Adding `--redo` runs the interview again. Adding `--check-integrations` skips the interview and only re-probes the plugin's integrations:

```
/privacy-legal:cold-start-interview --check-integrations
```

Use the bare command for initial setup, `--redo` when you want to go through the interview a second time, and `--check-integrations` when the integrations are the only thing that needs another look.